The C# SDK from Anthropic leaves the order of per-request middleware to you. In C#, middleware that intercepts requests and responses takes the form of handlers, registered at client creation like this:

```csharp
Handlers = [first, second]
```

For a single request, you set a whole new list of handlers, and they run in that list's order, with each one wrapping the next. Every other Anthropic SDK places middleware added for one request after the client's middleware automatically. C# has no such automatic placement.